**Our worker logged a warning during a memory sync, and the agent's latest paragraph was gone from the file. The event stream shows a clean `write`. What happened? Self-hosted Claude Managed Agents.**

That matches a sync conflict. In a self-hosted sandbox, `write` and `edit` act on the local copy of the memory store, and `EnvironmentWorker` reconciles it with the store at intervals (15 s by default). If the file the agent touched also changed remotely since the previous sync, the store wins. At the next sync the worker keeps the store's version, overwrites the local file and logs a warning.

The tool call succeeded when it ran, and no error is sent to the agent afterwards, so a successful result doesn't prove that the change survived. To recover, the agent can read the file again and re-apply its change on top of the store's version.